**Rubric principle: mandate the feedback format**

"Mandate the feedback format" is a rule for rubrics in Outcomes, a feature of Claude Managed Agents (beta). It matters because the grader's explanation is the only signal that the writer agent receives. The rubric should ask the grader for a one-line scoreboard first. After that comes one bullet per failure, each stating what's wrong and what to do about it.